The Top Deals table in the S&P Global funding-digest skill is a compact table of the 4–6 most notable funding deals, placed near the bottom of the skill's single slide. Its columns are Company, Type (Series X), Announced, Closed, Amount ($M), Pre-Money ($M), Post-Money ($M), Lead Investor and Deal Link. Announced and Closed are required, must always be present, and show dates in `MMM DD` format, such as "Jan 15". An unavailable date, or an undisclosed pre-money or post-money valuation, is shown as "—".